`oauth.authServerMetadataUrl` is a config option for MCP servers that Claude Code added in version 2.1.69 (March 5, 2026). It specified a custom OAuth metadata discovery URL for a server. The option was intended for the case in which standard discovery failed, giving the user a way to name the discovery URL directly in that server's configuration.